# Review comments on a team note about Claude Desktop SSH sessions

A teammate drafted onboarding notes for SSH sessions, in which Claude Desktop runs Claude Code on a shared build server. Each quoted line is followed by the reviewer's correction.

> "All your skills come with you."

Not all of them. Desktop copies most skills from your Claude account, but skills in `~/.claude/skills/` stay on your computer. Copy that folder to `~/.claude/` on the server, then start a new session.

> "Every plugin is copied, and tokens in plugin files stay local."

Desktop copies most enabled user-scope plugins and most Claude account plugins, and the session lists those it omitted. Plugin and skill files are copied unchanged, so remove secrets unless you trust the server with them.

> "Servers in `claude_desktop_config.json` keep running on your laptop."

Most of these MCP servers start on the remote machine, so their commands must be installed there. Their arguments and `MCP_` environment variables are sent to the server, and the same caution about secrets applies.

> "Hooks sync automatically."

Hooks and settings in `~/.claude/settings.json` aren't copied. Put them in the same file on the server, copy the hook scripts, update the script paths, and start a new session.

> "Our hook runs `claude`, and Desktop's sign-in covers it."

Desktop signs in only the SSH session. A hook or script that runs `claude` needs you to sign in to Claude Code on the server, and that sign-in remains saved until you log out there.